A training coordinator can see that forty people used the Atlassian connector in Claude, but she wants a per-person view so she can invite frequent users to help run a workshop.

The `group_by[]` parameter on the Claude API's beta Get Connector Usage endpoint breaks usage out by a dimension:

```
GET /v1/organizations/analytics/connectors?date=2026-06-08&group_by[]=user_id
```

It supports `user_id` for members, `rbac_group_id` for role-based access control groups, and `product` for product surfaces. An unsupported dimension returns 400, and the array accepts at most 100 entries. Each grouped row carries the requested dimension values as additional fields, so her rows include the user id. Grouped results paginate like ungrouped ones, through `next_page`. Her organization must be on a Claude Enterprise plan, and the API key must have the `read:analytics` scope.